Some safety classifier refusals reach your code however many backup models the Claude API request names. Picture a list with three entries in which the first entry refuses: if that refusal's category is barred from retries, entries two and three never run. The same early stop applies when the originally requested model refuses for such a category, and `"default"` routing also lets the refusal stand. In the server-side fallback beta, enabled by the `fallbacks` field, these are the excluded categories.